**`src_language` IDs for Zoom RTMS transcripts**

`src_language` is the field in the Zoom RTMS `transcript` settings that names the language to transcribe, using a numeric ID. The troubleshooting guide in the Zoom Plugin for Claude gives five of the IDs, and the list is partial: 9 is English, 4 is Chinese (Simplified), 20 is Japanese, 21 is Korean and 28 is Spanish.

```javascript
transcript: {
  content_type: 5,
  src_language: 9,   // English
  enable_lid: false  // Fixed language, no auto-switch
}
```